**Decision, investigation or observation**

A reschedule move for the scheduler is a decision, since it waits on an approval. An uncoded stop is an investigation, because something must be found out first. An observation calls for no action today. Every exception needing someone gets one of these types in its own row, next to issue, impact, next step and owner role. Roles come from the source data or are marked *"suggested: <role>"*; personal names absent from the data are never used. An empty approval queue reads *"No decisions waiting today."* This is the "Today's actions" section of `daily-production-report` in Claude for Manufacturing.